On a screen share, a mentor is guiding a bootcamp graduate who is building a chore-splitting app for roommates. "Now type a name," the mentor says. The graduate sees no name field, only a list of connection options.

Nothing has gone wrong. After a click on **Create key**, the Claude Console's dialog can begin by offering other ways to connect. To carry on toward a Developer API key, the secret that lets code call Claude, the graduate clicks **Somewhere else**. The dialog then lets her name the key and choose its settings: **Expires** for its lifetime, which can't be altered afterwards, **Linked account** for who the key acts as, and **Scope** for the workspace it works in. When the dialog doesn't show those other options, she can go straight to naming.